A finance controller at a shipping company is asked to approve a pilot of Claude in Slack for three departments. The company has an invoiced Claude Enterprise plan, and she asks what the largest possible bill could be. As things stand, there is no ceiling: on an invoiced Enterprise plan, Claude Tag usage bills to the invoice with no upper bound until a spend limit is set.

The spend limit is a monthly cap on how much Claude Tag can use. For invoiced Enterprise organizations it is recommended rather than required, unlike on a Team plan, where funding and a limit must come before anything runs. To cap exposure during the pilot, she has an admin enter an amount at `claude.ai/admin-settings/usage/claude-tag`.